Client confidentiality raises the question of which account tier, Team or Enterprise, a law school clinic should use. Anthropic's Claude for Law School Clinics plugin leaves that decision to the IT and ethics review of each individual clinic, and its README lists it under open questions. On data handling in Claude Cowork, which can host the plugin, the README says: "Cowork's desktop architecture processes data locally." The plugin is published as `legal-clinic` in the claude-for-legal GitHub repository.